**Questions about setup checks on a customer-held EFS bucket in Amazon S3**

*Which role serves "Test setup"?*
In the Terraform file for an Enterprise Frontier Safeguards (EFS) bucket on Claude Platform, the verify role handles "Test setup" and the checks that come later. Its policy is `anthropic-verify`.

*Where may it place test objects?*
It works under `verify/*` and `safeguards-data/verify/*`. There it has `s3:PutObject`, `s3:GetObject`, `s3:GetObjectVersion`, `s3:DeleteObject` and `s3:DeleteObjectVersion`, and it may list versions. It can also read the bucket's configuration.

*Why is there a probe under `transcripts/`?*
The setup check also uses the transcripts role, under the source identity (purpose name) `anthropic-efs-transcripts-check`. That identity's S3 access ends at `transcripts/test-setup/*`. It writes a probe, a test object, using SSE-KMS, the key's ARN and `If-None-Match`. It can list the probe's versions and clear it with `s3:DeleteObject` and `s3:DeleteObjectVersion`.

*Some verify grants seem unused. Why are they there?*
Five of them cover calls that Anthropic was not making when the file was written. They are included so that a future use requires no update:

- `ReadInventoryManifests`: `s3:GetObject` on `manifest.json` and `manifest.checksum` files beneath `inventory/` and `safeguards-data/inventory/`
- `ListInventoryReports`: `s3:ListBucket` on those two prefixes
- `s3:GetBucketTagging`
- `s3:GetIntelligentTieringConfiguration`
- `kms:DescribeKey`

*Can these roles generate data keys or decrypt outside S3?*
No. The verify and transcripts roles, like the review role, receive `kms:GenerateDataKey` and `kms:Decrypt` in a statement named `EncryptAndDecryptThroughS3`, where `kms:ViaService` admits only requests that pass through S3.